A developer at an ad network asks Claude to turn a written policy into JSON rules, and she spot-checks every field name by eye because one typo could break a rule. The Claude Cookbook guide "Content policy enforcement with Claude" (published August 13, 2026) replaces that habit with a static check from the Python code that ships with the notebook:

```python
problems = validate_document(doc, schema, context_schema)
```

Here `doc` is the ruleset, `schema` describes the fields extracted from content, and `context_schema` describes placement details such as `state`. The result lists problems keyed by rule id. It catches invented fields, such as the misspelled `creative_has_disclamer`. It catches values outside an enum, such as `"liquor"` for `ad_category`, and context keys such as `state` inside a rule's `when` condition. The guide's data is synthetic, and its rules aren't compliance guidance.